Thinking block clearing helps manage both context size and prompt caching when a conversation includes `thinking` blocks from previous turns. A request enables it by adding a `clear_thinking_20251015` edit under the Claude API's context editing beta. In this Python SDK call, the last 2 assistant turns, counting the one in progress, retain their thinking:

```python
client = anthropic.Anthropic()

response = client.beta.messages.create(
    model="claude-opus-5-6",
    max_tokens=16000,
    messages=[{"role": "user", "content": "Hello"}],
    betas=["context-management-2025-06-27"],
    context_management={
        "edits": [
            {
                "type": "clear_thinking_20251015",
                "keep": {"type": "thinking_turns", "value": 2},
            }
        ]
    },
)
```